Overnight, a watchdog script at a bakery chain halted the agent that drafts flour orders. In the morning the agent's creator, who isn't an administrator, finds the bug, fixes it and discovers that her single sign-on token can't get the agent running again.

The cause is the credential that the script used. It sent the pause request to the self-hosted Claude Managed Agents server with the server API key in the `x-api-key` header, and that key counts as an administrator. With the built-in roles, a pause set by an administrator can be lifted only by an administrator. The pause response shows this origin as `"paused_by": { "type": "api_actor", "api_key_id": "server" }`.

She therefore needs an administrator to unpause the agent. Teams that automate pauses with the server key should have one reachable for restarts.